A connector table is the planning record for connectors, the links that give Claude access to other applications, in a Claude Enterprise rollout. Each row lists the connector, who gets it, and its depth: read-only or read-write. Every row with write access goes to the risk owner, together with three things: the workflow that needs it, the group that carries it, and the read-versus-write risk framing, in which read lets Claude see a system and write lets Claude change it.